bunq, Europe's second-largest neobank, saw its automated resolution rate for support improve by 8% with Claude's reasoning, according to Anthropic's bunq customer story. The improvement brought total automation to over 80% of all support tickets. The story adds that users get faster, more reliable answers without waiting in queues or navigating complex phone trees.